Lena, a data architect, plans to let her company's AI agent search years of analysts' saved queries, reasoning that most answers are already in there.

Anthropic's data team tested that idea in what it called its most useful ablation, an experiment that changes one component. It gave its analytics agent direct grep access to thousands of files of dashboard, transformation and analyst-notebook SQL, and verified in transcripts that the agent read them before every answer. Accuracy moved by less than a point in either direction. For questions the agent got wrong, the answer was in the corpus about 80% of the time, yet its presence did not predict getting them right. The team concluded that its bottleneck was structure, meaning mapping a question to the right entity, and not access to prior work. That finding redirected months of roadmap.